**Rotate token** is the control on the tunnel detail page in the Claude Console that replaces a tunnel's token when the deployment has no programmatic access. For Claude Platform MCP tunnels (research preview) on Docker Compose, clicking it is the first of three steps. Next, update `TUNNEL_TOKEN` on each host, and then restart the cloudflared service there:

```bash
export TUNNEL_TOKEN='eyJ...'
docker compose up -d cloudflared
```